x86, the 32-bit architecture, has its own placement rule for a Zoom Meeting SDK app on Windows. The Zoom plugin's deployment guide in Anthropic's knowledge-work-plugins repository says the Microsoft Visual C++ runtime DLLs must be copied to both the `bin` directory and the `bin/aomhost` directory. This differs from x64 and ARM64 deployments, where `bin/aomhost` is removed before the runtime DLLs are copied.